**Decision guide: which way should an Enterprise organization delete a Claude Tag session?**

As of Anthropic's December 4, 2026 changelog entry, an Enterprise organization that uses Claude Tag has two deletion methods. The choice depends on whether the goal is a standing rule or the removal of one particular session.

**Is the target one specific session started in Slack?**
Use the Compliance API. Take the ID of that Claude Tag session and send a DELETE request with the ID to the Compliance API endpoint for this purpose. The endpoint was announced as beta, and it handles sessions one at a time.

**Is the goal to clear out sessions that have gone quiet?**
Use the retention setting. In Organization settings > Data and privacy, set "Retention period for Claude Tag sessions". Sessions that remain inactive beyond that period can then be deleted by the setting automatically.

**Is anything still running in the session?**
Check before sending a DELETE request. Deleting a Claude Tag session halts whatever work is still in progress inside it.

**Has all the output been saved?**
Unsaved output is lost when the session is deleted, so save what is needed first.

**Might someone want the session back later?**
There is no restore. Once a Claude Tag session has been deleted it cannot be recovered, which makes it worth confirming the session ID before an API deletion and choosing the inactivity period carefully before setting it.